**Q: I'm curious what Cresta's engineering leadership thinks it gains from building on Anthropic. Has anyone there said?**

A: Xiangru Chen, VP of Engineering at Cresta, addressed this in Anthropic's October 2026 article about Conductor, the agent builder that Cresta runs on the Claude Agent SDK. "Anthropic gives us a strong, general-purpose foundation for agentic software development. That lets us put our engineering investment where Cresta creates the most durable customer value," Chen said. In Conductor, the SDK handles general execution work such as calling tools and running code, while Cresta adds its own customer experience workflows, tools, and domain context.